Claude can look through a large tool catalog in one of two ways: by writing regex patterns or by phrasing queries in natural language. A developer using the Claude API with a Claude 4.5 or later model picks the style by choosing a variant of the tool search tool. Pattern-based searching comes from the Regex type, `tool_search_tool_regex_20251119`, while natural language searching comes from the BM25 type, `tool_search_tool_bm25_20251119`. A request that wants natural language queries adds this entry to `tools`:

```json
{
  "type": "tool_search_tool_bm25_20251119",
  "name": "tool_search_tool_bm25"
}
```